Helen, a market researcher, carries her laptop half open down the hallway so a long Claude task won't be interrupted. With Claude Cowork that precaution is often unnecessary: a cloud task she has already started can keep running after she closes the lid. What changes is access to her machine. Claude depends on the Claude Desktop app to reach things on the computer, so when the app is closed the task continues but can't get to her local files. Before packing up, Helen should ask whether the remaining work needs anything from her folders. If it does, she keeps Claude Desktop open. If it doesn't, she can shut the laptop and wait for the phone notification that the task finished or needs input.